A homograph attack uses Unicode characters to make one domain name look like another, and it can bypass the domain filters on Claude API server tools. For example, a name whose first letter is a Cyrillic character resembling the Latin "a" looks identical to `amazon.com` yet is a different domain. Keep `allowed_domains` and `blocked_domains` entries to ASCII-only names, and audit entries already in those lists for non-ASCII characters.